**Claude Code and plugin component types**

Claude Code supports more kinds of plugin components than the other Claude surfaces, chat and Cowork. A Claude plugin is a folder of skills, MCP connectors, commands, and agents, and not every app loads everything that the folder can contain. Agents and hooks are examples of components that only some apps load: they work in Claude Code and Cowork. Chat ignores them without an error, except in a conversation with the unified Claude experience, which combines chat and Cowork.